**Choosing the shape of an answer extracted from an image**

A fund name plus a list of trades is the shape that the Claude Cookbook LlamaIndex multi-modal notebook (March 8, 2024) wants back from its sample image. In Python it expresses this as nested Pydantic models: `TickerInfo` describes one trade, and `TickerList` holds a `fund` string and a list of them. To have the answer parsed into that structure, the outer class is handed to `MultiModalLLMCompletionProgram.from_defaults` as `output_cls`.

```python
class TickerList(BaseModel):
    """List of stock tickers."""
    fund: str
    tickers: list[TickerInfo]

llm_program = MultiModalLLMCompletionProgram.from_defaults(
    output_cls=TickerList,
    image_documents=image_documents,
    prompt_template_str=prompt_template_str,
    multi_modal_llm=anthropic_mm_llm,  # an AnthropicMultiModal instance
    verbose=True,
)
```